Five questions decide how strong a received DMCA takedown looks. One concerns authorization, which may come from a negotiated or implied license, Creative Commons terms, a prior settlement or an assignment. Another walks the four fair-use factors associated with *Lenz v. Universal*. The rest ask whether the notice has defects, whether the host met §512(g) by offering notice and a chance to counter, and whether the sender is a troll who repeatedly files overbroad takedowns on that platform. Together they make up the assessment step in respond mode of the takedown skill in Anthropic's claude-for-legal ip-legal plugin.